**Listing and subscribing to server events with the MCP Inspector**

Browsing a server's event types and subscribing to them by poll, push or webhook is done in the **Events** tab of the MCP Inspector web client. The TUI has its own Events pane, and the `events/*` methods are available from the CLI and mcpdo. Two conditions apply: the connection must be on the modern protocol era (MCP revision 2026-07-28), and the server must advertise the modern-only Events extension, `io.modelcontextprotocol/events` (SEP-3415).